Tomasz is writing a small HTTP client by hand for a publishing house's editing assistant. Before he sends a change to an existing agent session, he wants to know what belongs at the top of the request besides authentication and the content type.

His call goes to Update Session, the beta Managed Agents endpoint of the Claude API (`POST /v1/sessions/{session_id}`). It accepts three headers, all optional: `anthropic-version`, a string; `anthropic-beta`, an array of beta values; and `anthropic-workspace-id`, a string. The reference example sends the first two, with the values `2026-10-21` and `managed-agents-2026-04-01`:

```bash
curl https://api.anthropic.com/v1/sessions/$SESSION_ID \
    -H 'Content-Type: application/json' \
    -H 'anthropic-version: 2026-10-21' \
    -H 'anthropic-beta: managed-agents-2026-04-01' \
    -H "Authorization: Bearer $ANTHROPIC_API_KEY" \
    -d '{"title": "Chapter 3 edits"}'
```